A rate of $1 per million input tokens and $5 per million output tokens applied, as of December 3, 2024, to one particular Claude offering in Amazon Bedrock. Customers reached it through cross-region inference in the US East (Ohio) Region, the region Anthropic named in its announcement. The offering was the latency-optimized, faster version of Claude 3.5 Haiku, powered by AWS Trainium2 chips.